**Creating and updating sprints through an AI assistant**

Creating a sprint, updating a work item or managing project activities through an AI assistant depends on having the required permissions in place. When that condition is met, a connector in the Claude marketplace on claude.com can perform create, update and manage actions on sprints, work items and project activities, its listing says. That connector is the Zoho Sprints MCP connector, which appears in the marketplace as Zoho Sprints.